**Which fields of an agent in Claude Managed Agents can be emptied out, and how? I left `description` and `skills` off my update and they're still there.**

Omitting a field preserves it, so clearing has to be explicit in the `POST /v1/agents/{id}` body. Send `null` to clear `system` or `description`. For the array fields `tools`, `mcp_servers` and `skills`, either `null` or an empty array `[]` clears them. Your case needs:

```json
{"description": null, "skills": []}
```

Two fields cannot be cleared at all: `model` and `name`. You can replace either with a different value, but an update cannot remove them from the agent.